**After renewing credentials on self-hosted Claude Managed Agents (Kubernetes), does any workload need bouncing?**

Yes, the dispatcher, which polls the server for work and gives each session a sandbox pod. One command completes both kinds of renewal:

```bash
kubectl -n cma rollout restart deployment/cma-dispatcher
```

Run it after the server chart's `helm upgrade` has stored a new environment key in the Secret, which happens when the chart-created key expires within 60 days. The restart is what makes the dispatcher read that new key. Run it again whenever you renew the dispatcher's certificate, after repeating the install's `openssl` command and the two `kubectl` commands that follow it. The deployment lives in the `cma` namespace, not in `cma-server`.